A market-research firm runs long competitor investigations on Managed Agents. The developer worries that a session will outgrow the model's context window, looks for a switch to condense old history, and also wants a dashboard marker whenever condensing happens.

No switch is needed. In Managed Agents, compaction, which replaces older conversation content with a summary, is always on. It compacts the session's conversation history so that it fits the context window. The Messages API works differently: there a developer opts in by adding a `compact_20260112` edit to `context_management.edits`.

For the dashboard, each compaction in Managed Agents emits an `agent.thread_context_compacted` event, so the firm can place one marker for each such event. Compaction in Managed Agents is in beta on the Claude API, Claude Platform on AWS and Claude Models on Google Cloud (Anthropic managed), with models such as Claude Opus 5.6 and Claude Haiku 4.5.